**Q: I installed the Token Weather mod for Claude Code, and now I have two numbers on screen that disagree about how full my context is. Which one is broken?**

Neither is broken, because they measure against different limits. Token Weather, a mod in the anthropics/claude-code-playground repository, draws a band above the prompt, and its percentage is a share of the full context window of the session's model. Claude Code's own "context used" notice counts against the auto-compact point, which is lower than the full window. The same usage can therefore produce two different figures.

The gap appeared in the mod's own testing, where the Token Weather band read 81% while Claude Code's notice read 90%. Those test runs used Claude Haiku 4.5, which has a 200k window.